Three dispatchers at a locksmith-booking service forward Anthropic's investigation requests to two senior staff, who read the conversations and write answers. The AWS administrator is deciding who gets what.

For an Amazon S3 Case bucket in Enterprise Frontier Safeguards (beta), Anthropic recommends access split by prefix, so that people who triage alerts don't see prompts and responses. The dispatchers read `review-cases/` and `review-notices/`. The reviewers read those plus `transcripts/flagged/`, and write to `review-responses/`.

Reading takes three permissions:

- `s3:GetObject` on the prefix
- `kms:Decrypt` on the bucket's key
- `s3:ListBucket` on the bucket, limited to the prefix with an `s3:prefix` condition

The condition matters because the rest of `transcripts/` can hold requests that don't lead to a Safety Case. Writing responses adds `s3:PutObject` on `review-responses/*` and `kms:GenerateDataKey` on the key.